**Q: Why do all the timings in my `/claude-api latency-optimize` results say "quality not checked"? The numbers look great.**

That label appears when the project has no eval, meaning no test that shows whether answer quality held. The timings can show a shorter wait, but nothing has verified that your Claude API application still answers as well as before.

Without an eval, this claude-api skill workflow presents its changes as proposals and never as wins, however good the seconds look. A win needs two things on your own workload: the eval showing that quality held and a measurement showing that the wait fell. Your timings supply only the second, so treat the changes as candidates until an eval has run on them.